Memory on Claude Team and Enterprise plans is private to each person once the organization turns it on. One staff member's memory isn't visible to colleagues. That privacy has a limit: memory is included in organization data exports. On both plans the Primary Owner, the single role that can run an organization-wide data export, therefore has a route to it.